# Key sheet: every dictionary shape in Anthropic's Python async tool loop

Claude's async tools, on models that support them, let a slow tool answer "running" first and finish later. Anthropic's Python loop for the Messages API builds two families of dictionaries: tool declarations and tool results.

## Declarations, in list order

| Position | Entry | Keys |
| --- | --- | --- |
| 1 | `run_tests` (custom, slow) | `name`, `description`, `input_schema` |
| 2 | `list_packages` (custom, quick) | `name`, `description`, `input_schema` |
| 3 | wait tool | `type`, `name`, `max_wait_seconds` |

The third entry is shorter than the others, with neither a description nor a schema:

```python
MAX_WAIT_SECONDS = 600

{"type": "wait_20261101", "name": "wait", "max_wait_seconds": MAX_WAIT_SECONDS}
```

## Results for a `run_tests` call

All of them have `type`, `tool_use_id` and `content`. The `status` key is what differs.

Work was submitted to the executor (the thread pool that runs it):

```python
{
    "type": "tool_result",
    "tool_use_id": tool_use_id,
    "content": f"Started the tests of {package}. They are still running.",
    "status": "running",
}
```

Work succeeded. The ID repeats the one in the running result, `content` is the value of the finished future, and `status` is left out:

```python
{"type": "tool_result", "tool_use_id": tool_use_id, "content": future.result()}
```

Input was unusable, because `package` was absent or wasn't a string. Nothing is submitted, so no running result ever exists for this call:

```python
{
    "type": "tool_result",
    "tool_use_id": tool_use_id,
    "content": "Missing input: package",
    "status": "failed",
}
```

A successful call therefore produces two results under one `tool_use_id`, and a call with bad input produces one.